A reading interventionist sits beside six-year-olds who follow print with a finger. She needs word practice they can point at, and an end-of-lesson check that doesn't give away the spellings.

For K–2 phonics/decoding lessons, the `k12-lesson-plan-creation` skill in Claude for Teachers sets student-page word work in big type that a child points to and reads, never as paragraph runs of words. In the Word path, this is a `display: "large"` table. Word lists for a pattern contain only that pattern plus graphemes already taught, and each word is to be read aloud to confirm every letter behaves as taught.

On the exit ticket, the child reads 3–4 target-pattern words aloud to the teacher, including one contrast word, such as a short-a word among a_e words. Dictation words are spoken by the teacher and never printed on the child's ticket.